**How to shape a Claude API request: key, length, randomness and JSON**

These four techniques come from the evaluation set of the Claude Cookbook guide "Retrieval augmented generation", published on July 2, 2024 and based on the Claude documentation of that time. They describe the Claude 3 and 3.5 period.

1. **Supply the API key.** The Anthropic Python and TypeScript SDKs accept the key as a parameter when you create a new Anthropic client. Leave it out, and the SDK falls back to the `ANTHROPIC_API_KEY` environment variable.

2. **Cap the reply at one token.** To limit Claude's response to a single token, set the `max_tokens` parameter to 1 in the request:

   ```json
   "max_tokens": 1
   ```

3. **Adjust randomness.** The temperature parameter governs how random Claude's output generation is, so it is the setting to change when the amount of randomness is the concern.

4. **Ask for bare JSON.** Prefilling means writing the start of Claude's response yourself. For the Claude 3 and 3.5 models of that time, a prefill of one opening curly brace, `{`, made the model skip its preamble and output a JSON object directly. The result was more concise and easier for a program to parse.

Each control answers a separate need. The key identifies the caller, `max_tokens` set to 1 restricts the length, temperature affects randomness, and the `{` prefill set the form in which the reply began. Treat the prefill behavior as recorded for those 2024 models.